# Questions on Re-Authorization and 401 Errors in the Zoom In-Client OAuth Example

These answers describe the in-client OAuth example from the `zoom-apps-sdk` skill of the partner-built Zoom plugin, kept in the `anthropics/knowledge-work-plugins` repository. In-client OAuth authorizes a user in a popup inside Zoom.

**Which call upgrades a guest mode user's authorization?**
The example uses `await zoomSdk.promptAuthorize()`. It is also the call for a user who needs to grant additional permissions. The initial authorization is started differently, with `zoomSdk.authorize({ codeChallenge, state })`.

**Does re-authorization need its own event handler?**
No. Calling `promptAuthorize()` fires the same `onAuthorized` listener, and the event gets the same handling as the first time. That handler reads `code` and `state` from the event and posts them to the backend:

```javascript
zoomSdk.addEventListener('onAuthorized', async (event) => {
  const { code, state } = event;

  const response = await fetch('/api/auth/token', {
    method: 'POST',
    headers: { 'Content-Type': 'application/json' },
    body: JSON.stringify({ code, state })
  });

  if (response.ok) {
    showApp();
  } else {
    showError('Authorization failed');
  }
});
```

**What does a 401 with `{ error: 'Not authorized' }` mean?**
It comes from `ensureAuthorized(req, res, next)`, the backend middleware that auto-refreshes tokens. The middleware sends this response when `req.session.tokens` is missing, meaning the session holds no tokens.

**What about a 401 with `{ error: 'Token refresh failed' }`?**
The same middleware returns this one when tokens were present but its call to the helper `refreshTokens(req)` threw an error. The status is identical in both cases, and the message identifies which check failed.